**I had the impression that the Coralogix plugin for Claude only pulls logs, and that for traces or metrics I'd still have to go elsewhere. Correct?**

No, it covers more than logs. The Coralogix plugin's listing in the Claude marketplace includes `get_logs_v1` for logs, `get_traces_v1` for traces and `get_schemas_v1` for schemas. Metrics have three tools of their own: `metrics__list_v1`, `metrics__metric_details_v1` and `metrics__range_query_v1`. Each of those three names has a double underscore after `metrics`, and all six end in `_v1`. The listing's description matches the tools, since it says the plugin enables Claude to work with "your logs, metrics, and traces" so you can explore and debug issues through natural language.